Checking that data is compatible is the job of `validate_adata.py`, while quality control, filtering and selection of highly variable genes fall to `prepare_data.py`. Training any scvi-tools model uses `train_model.py`; neighbors, UMAP and Leiden use `cluster_embed.py`; differential expression analysis uses `differential_expression.py`. Combining several datasets calls for `integrate_datasets.py`, and scANVI label transfer calls for `transfer_labels.py`. Together these are the seven CLI pipeline scripts that the scvi-tools skill of Anthropic's Bio-Research plugin keeps in `scripts/`. They are modular, so a user may chain them or change them to suit.